**Q: I built an MCP server a while ago that sends its own requests to the client in the middle of a tool call. Will that still work with the 2026-07-28 spec?**

No. The 2026-07-28 version of the Model Context Protocol (MCP) specification introduced Multi Round-Trip Requests (MRTR), and MRTR replaced server-initiated requests. This was a breaking change: the earlier pattern, in which the server sent a request of its own to the client, is no longer supported in that version.

With MRTR, your server answers the client's request with a result saying that more input is needed. The client collects that input and then retries its original request with the input attached. To target 2026-07-28, rework every place where your server calls out to the client so that it follows this exchange.